An agent that drafts catering menus occasionally answers one turn normally and then can't be resumed from that answer. The logs show that some of these replies ran out of room partway through a supplier-lookup call.

This is a known cause of `thread_not_found`, the 404 error code for message threads (Messages API beta, header `message-threads-2026-08-12`). The API can serve a turn without storing it, and a response that ends in a tool call cut off by `max_tokens` is one it doesn't store. Other causes give the same code: the thread expired, the previous response is still generating, or a fallback model wrote the previous response. A thread keeps one model, so a fallback model's turn isn't stored.

Since the error doesn't name its cause, the agent must keep its own copy of the conversation and send it in a new create request with `system` and `tools`.